An incident investigator sees an odd login and has several clues around it, but she still needs to work out who was involved and why it happened. She asks where an AI model fits into this kind of work. According to Anthropic's case study, Panther, a cloud security monitoring platform, uses Claude predominantly for agentic tasks, meaning work carried out by an AI agent. The focus is interactive analysis, correlation and resolution of security alerts. Panther's founder Jack Naglieri said: "Claude is especially great at reasoning when several data points are presented that provide context for why a behavior is happening and who is involved." His claim depends on that context being supplied. The model he named for Panther's more sophisticated analysis is Claude 3.5 Sonnet.